**Q: New to Claude Tag here. If I delete a domain entry that allowed a host on my Bundle, does that host become blocked automatically?**

Not necessarily. In the beta Claude Tag API, a Bundle Domain is an entry by which a Bundle allows or blocks requests to hosts, and you remove one with Delete Bundle Domain:

```
DELETE /v1/organizations/claude_tag/bundles/{bundle_id}/domains/{domain_id}
```

Once it is gone, the requests it used to allow or block are decided by whatever else covers them. Deleting the entry removes its say in the decision and does not by itself put the opposite rule in place. The same applies when the deleted entry was a block: the outcome for those requests then depends on what else applies to them.